**Q: I assumed the only quality check the bio-research plugin suggests for scANVI's cell type labels is looking at the model's own confidence. Is there anything else?**

There is a second check. The label transfer reference in the scvi-tools skill, part of the bio-research plugin in Anthropic's knowledge-work-plugins repository, gives two quality control steps for scANVI predictions. Confidence filtering splits query cells by `prediction_score`, the highest class probability that scANVI assigns to a cell, into high and low confidence groups. Marker validation compares the predictions with known marker genes, for example by printing the mean expression of CD3D and CD3E in cells predicted to be T cells. One check relies on the model's scores, and the other on gene expression in the query data.